**Q: When I reassemble text fragments from a Managed Agents session, how do I know whether a piece starts a new block or continues an earlier one?**

Use the `index` field. On a `content_delta` object (`BetaManagedAgentsDeltaContent`) in the beta Managed Agents Sessions API, the optional `index` number says which entry in the previewed event's content array the fragment lands in. When the index is new, insert the fragment's content as that entry. When an entry already exists at that index, append the content to it.

```json
{ "type": "content_delta", "index": 0, "content": { "type": "text", "text": "Hel" } }
{ "type": "content_delta", "index": 0, "content": { "type": "text", "text": "lo" } }
```

Here the first fragment creates entry 0 and the second appends to it, giving "Hello".